**Q: Claude's tool call came back cut off halfway. I can see most of the arguments, so can I salvage them, run the tool myself and carry on?**

Don't. When a Claude API response contains an incomplete tool use block (the part of the response where Claude specifies a tool call), the fix is to increase the `max_tokens` parameter so that you get the full block. Extracting partial information from the incomplete block and executing the tool client-side is not the recommended approach, and it could cause errors or unexpected behavior. The Claude Cookbook RAG guide of July 2, 2024, written for older Claude 3 models, shows this directly: its evaluation judge, Claude 3.5 Sonnet, marked the salvage workaround as incorrect and the larger `max_tokens` as the right solution.